**Exercise with solutions: sorting a product's Bedrock workloads for attribution**

A writing-assistant company calls Claude on Amazon Bedrock (`bedrock-runtime`) in five ways. It wants each request attributed to an end customer through a user profile ID. For each workload, decide whether to send the ID and where to put it.

1. A chat feature that streams replies through `Converse`.
2. A summarizer that calls `InvokeModel`.
3. A nightly batch inference job.
4. An older feature that runs on Claude Opus 4.1.
5. A Python service on an earlier version of the `AnthropicBedrock` SDK client.

**Solutions**

1. Send it. `Converse` supports user profiles on `bedrock-runtime`, as do `InvokeModel` and the Messages API, and streaming is included. The field belongs in `additionalModelRequestFields`:

```json
"additionalModelRequestFields": {
  "user_profile_id": "uprof_011CZkZCu8hGbp5mYRQgUmz9"
}
```

2. Send it as `user_profile_id` at the top level of the body, the general location on Amazon Bedrock.

3. Omit it. Batch inference jobs should carry no ID, and the job's requests won't be attributed.

4. Omit it. Claude Opus 4.1 is the only model on Amazon Bedrock that doesn't accept the ID, and a request with one can be rejected with a `400`. This traffic also stays unattributed.

5. Send it, but don't assume the client does so. An earlier version attributes nothing unless the service adds the ID itself. The latest version takes the ID as the `bedrock-mantle` client does. Look up which models need an earlier SDK version before choosing to upgrade.